**Does removing a user from Claude Enterprise delete their data?**

*I've always understood that taking someone off the member list wipes their account and chats. We're emptying our Claude Enterprise organization after a move to a cloud provider, so that takes care of deletion too, correct?*

No, removal and deletion are separate. A user you remove from a Claude Enterprise organization loses access immediately, but removal doesn't delete their account or their data. In fact, a removed user's data is still included in the Primary Owner's exports.

To have a removed user's data deleted, contact Anthropic Support. Deleting the entire organization also goes through Support, and that request must come from the Primary Owner.